While debugging a chat tool, a student tries to find the code behind a type she imported from `streaming` in the Anthropic Rust SDK (repository anthropics/anthropic-sdk-rust). The path she guessed from the module name did not lead her to it.

She has met the exception to the layout rule. According to the repository's CLAUDE.md, a file's path is its module's path, except for the stream types in `src/helpers/messages` and their beta aliases in `src/helpers/streams.rs`, which are public in `streaming`. Those are the two places to look.

Three more conventions help her navigate. Helpers for what is in beta are under `helpers::beta`. A beta helper with a stable twin has the twin's name with `Beta`, as `BetaMessageStream` does. Code that several helpers share is in `src/helpers/internal/`.